To keep Claude Sonnet 5.5 on track during long chess-coaching sessions, one developer rewrites the system prompt every turn with notes on what Claude worked out so far. She has been hunting for a switch that would carry the reasoning forward properly.

There is nothing to enable. Preserved thinking, which determines which thinking blocks from earlier turns Claude can use, is always on in both the Messages API and Managed Agents for models that have it, including Claude Sonnet 5.5.

With the Messages API, she sends assistant turns back exactly as the API returned them. Usable blocks stay in context and are billed as input.

Her workaround should go. A thinking block is tied to `system`, `tools`, and every earlier message, so changing any of them fails the prefix check, which compares what came before the block. The request can then get a 400 error.